# Decision guide: what to do after the MCP tunnels quickstart works

MCP tunnels let Claude call a private MCP server. On Claude Platform they are in research preview. The quickstart runs a proxy, `cloudflared` and a sample server under Docker Compose with manually provisioned credentials, the shortest route for local testing. The next move depends on the goal.

**Test your own server locally.** Keep the quickstart stack. Define the server in `docker-compose.yaml` or attach it to the same Docker network, add its route to `config/mcp-proxy.yaml`, and run `docker compose restart mcp-proxy`.

**Call a tunneled server from Claude.** Use the Claude Console:

1. Visit `platform.claude.com/sessions` and click **Create session**.
2. Open the **Agent** dropdown, select **Create new agent**, and name it.
3. Click **MCP server** under **MCP servers** and pick the tunnel.
4. Fill in **Subdomain** and **Path**. For the quickstart's sample server, the values are `echo` and `mcp`.
5. Choose an environment, then click **Create session**.

**Move to production.** Two deployments are available:

| Option | Where it runs | Credentials |
|---|---|---|
| Docker Compose | A single host, hardened | Works with or without programmatic access |
| Helm | Kubernetes | Managed automatically |

A team that runs Kubernetes and wants automatic credential management fits the Helm deployment. A team with one machine fits the production Docker Compose deployment, and it can decide whether to use programmatic access.